# The `contents` array of an MCP App resource

The `contents` array is what the callback passed to `registerAppResource` returns in the JavaScript MCP Apps SDK (`@modelcontextprotocol/ext-apps` 1.x). An MCP App is interactive UI that an MCP server renders inside a Claude conversation, and each entry describes that UI with four fields. `uri` is the `ui://` URI. `mimeType` is `RESOURCE_MIME_TYPE`, the SDK's export for the required `text/html;profile=mcp-app`. `text` is the HTML string to render. `_meta` holds UI metadata such as the content security policy (CSP). In this example `DICE_UI` is the URI constant and `DICE_HTML` the markup.

```js
contents: [{
  uri: DICE_UI,
  mimeType: RESOURCE_MIME_TYPE,
  text: DICE_HTML,
  _meta: { ui: { csp: { resourceDomains: ['https://unpkg.com'] } } },
}],
```